A slow custom tool may still be working when the application sends the next user message with results for Claude's tool calls. The Claude API has an optional way to handle this case: the `tool_result` block for that call carries `status: "running"`, and the application delivers the tool's output in later messages. The feature that allows a running status on a result is called async tools.